**Design note: why our form-filling Agent Skill ships its own Python scripts**

*Context.* An Agent Skill pairs instructions for Claude with optional bundled files. Ours handles PDF forms.

*Decision.* We bundle utility scripts even though Claude could generate equivalent code. Ready-made scripts are more dependable than generated ones, behave consistently across uses, skip code-generation time and spare tokens. An instruction file only has to reference a script, and Claude can run it without bringing its contents into context. In our layout, `pdf/forms.md` says to run `python ./extract_fields.py <input.pdf> <fields.json>` from its own directory, which executes `pdf/extract_fields.py`.

*Convention 1: describe the interface.* Each entry lists the script name with a one-line purpose, the precise bash command and the output format. For `analyze_form.py` ("Extract all form fields from PDF"):

```bash
python scripts/analyze_form.py input.pdf > fields.json
```

```json
{"field_name": {"type": "text", "x": 100, "y": 200}}
```

*Convention 2: solve errors in the script.* A bare `return open(path).read()` simply fails and hands the problem to Claude. A `process_file(path)` function should instead catch `FileNotFoundError`, print a message, create the file with default content and return `""`. On `PermissionError` it prints a message and returns a default.

*Convention 3: explain every setting.* Unexplained values like `TIMEOUT = 47` or `RETRIES = 5` are "voodoo constants" (Ousterhout's law), and Claude cannot be expected to find a value that we ourselves do not know. We write `REQUEST_TIMEOUT = 30` with a comment that HTTP requests typically finish within 30 seconds, and `MAX_RETRIES = 3` with a comment that most intermittent failures clear by the second retry.